**Q: I want to invite our new team lead to our Console organization as an admin using the Claude API. Do I just set `role` to `admin`?**

No, the `admin` role cannot be assigned through the API. For Console and API organizations, the Create Invite endpoint (`POST /v1/organizations/invites`) accepts four roles: `user`, `developer`, `billing` and `claude_code_user`. A valid body for this kind of organization looks like this:

```json
{
  "email": "user@example.com",
  "role": "developer"
}
```

The `managed` value also exists on the `role` parameter, but it belongs to the list for Claude Enterprise organizations, which accept `user` and `managed`. The `role` field of the returned invite object does list `admin` among its possible values, but that field covers more roles than you are able to request.